# Who reads what: sorting a Claude web search response by audience

A Claude Messages API response that used the web search tool mixes material for three audiences, and sorting it that way shows what to display, what to log and what to preserve.

## For the end user

The answer lives in `text` blocks, often more than one. An uncited fragment such as "Based on the search results, " can precede a block that states the claim and lists `web_search_result_location` objects in `citations`. Citations are always enabled for web search. Outputs shown directly to end users must include citations to the original source. If you alter the output first, for instance by reprocessing it or combining it with your own material, consult your legal team and display citations as appropriate.

## For the developer

Three fields of a `web_search_result` item are readable: `url` and `title` describe the source page, and `page_age` gives the time the site was last updated.

Dynamic filtering adds more to inspect. In that mode, code execution filters results before they reach the context window; it requires `web_search_20260209` or later with Claude 4.6 and later models or Claude Mythos Preview, and is not offered on Microsoft Foundry or Claude Models on Google Cloud (Google managed). The response then includes code execution result blocks, and a `caller` field on each nested `server_tool_use` and `web_search_tool_result` pair names the code execution call that made the search.

## For the API

The fourth result field, `encrypted_content`, must be passed back in multi-turn conversations, where the API decrypts it to rebuild the search results in Claude's context. Return the assistant's blocks untouched, since a missing or modified value causes a 400 validation error.